In Anthropic's marketing plugin, the `content-creation` skill gives specific instructions for the opening and middle of a blog post. The introduction should hook the reader with a question, a statistic, a bold claim or a relatable scenario, say what the post will cover, and include the primary keyword. Each body section gets a descriptive H2 subheading, with H3 used for subsections, and develops one core idea supported by evidence, examples or data.